**No need to resend every limit**

Diego's deployment script reads all of a workspace's limits, edits one, and posts the entire set back. He built it that way out of fear that anything he left out would be wiped.

That round trip is unnecessary with Set Workspace Rate Limits, the Claude API endpoint `POST /v1/organizations/workspaces/{workspace_id}/rate_limits/{rate_limit_id}` in the beta organization API. It is a partial update: only the limiter types named in the `limits` array change, and types left unnamed keep their current value. This body touches one limiter and nothing else:

```json
{"limits": [{"type": "input_tokens_per_minute_cache_aware", "value": 80000}]}
```

The rule also means that omitting a type does not remove its override. To clear one, Diego has to name the type and send `"value": null`.